**Two headers that vanished from the types**

After bumping a dependency in an old document-summarizing service, Tunde saw type errors on request objects that had compiled for weeks. The objects carried the API key header and the beta header alongside the other request parameters. The service used the Anthropic TypeScript SDK and had jumped from version 0.11.0 to a later one.

The likely cause is version 0.12.0, released 2023-12-21. It removed the `anthropic-beta` and `x-api-key` headers from the param types, which are the TypeScript types that describe a request's parameters. The release listed this removal as a breaking change.

To confirm, Tunde can search the codebase for `anthropic-beta` and `x-api-key` and check whether either appears inside a typed params object. Any such use reflects the types as they stood before 0.12.0 and has to come out of that object.